**Q: I keep hearing about Cresta. My impression is that it only makes AI agents that run customer conversations with no people involved. Is that right?**

A: That covers only one part of it. As Anthropic's October 2026 profile describes it, Cresta's customer experience (CX) platform does three things. It powers AI agents that handle conversations on their own. It provides real-time guidance for the human agents who work alongside those AI agents. It also surfaces conversation intelligence that shows the business where to improve. Human agents are therefore part of the picture, and Cresta sees customer interactions at volume through this platform.